**Up to 67% faster on 40MB+ sessions**

Up to 67% is the speedup Anthropic's changelog reports for reopening sessions of 40MB or larger in Claude Code 2.1.116. The next release, 2.1.117, addressed large sessions that have gone stale by offering a summary before they are re-read, a behavior that already existed for the `--resume` flag. Both changes apply to the `/resume` command.